# The Artifact Pattern in Anthropic's AI Fluency Index

Anthropic's AI Fluency Index report, published February 23, 2026, measured how often people show specific collaboration behaviors in Claude.ai conversations. One analysis looked at artifacts, meaning outputs such as code, documents and interactive tools. It set 1,209 conversations that involved artifacts beside 8,621 that did not.

The behaviors belong to three competencies. Description and delegation behaviors, such as clarifying a goal or specifying a format, rose in artifact conversations. All three discernment behaviors fell: checking facts, questioning reasoning and identifying missing context.

The report proposed three possible explanations without settling on one:

1. **Finished appearance.** Polished, functional-looking work may not seem to need further questions, so users treat it as done.
2. **Task type.** Artifact tasks may depend more on aesthetics or functionality than on factual precision. Designing a UI differs in this way from writing a legal analysis.
3. **Unseen evaluation.** Users may run the code, test the app elsewhere or share a draft with a colleague, and never mention it in the chat.

The measurement method makes the third explanation hard to rule out. Each behavior was marked as either present or absent in a conversation, which likely loses partial, arguable or overlapping cases. Behaviors that users perform without expressing them were also missed, including mentally fact-checking Claude's claims and judging an artifact through testing and practical use.

Whichever explanation holds, the report argued that the pattern deserves attention. As AI models become more capable of producing polished-looking outputs, it expects the skill of critically evaluating them, in conversation or by other means, to gain value rather than lose it.